**Design note: tying the tool runner's lifetime to the event loop in Managed Agents (TypeScript)**

A client that uses custom tools in a Claude Managed Agents session can run two tasks at once. One is the session tool runner from the beta APIs of `@anthropic-ai/sdk`, which executes allowed custom tool calls. The other is an event loop written by the developer, named `followSession` here, which reads the session's event stream. This note explains how the two are shut down.

```typescript
// runner comes from client.beta.sessions.events.toolRunner(...)
async function runTools() {
  for await (const call of runner) if (call.isError) console.error(`${call.name} failed`);
}
const stop = new AbortController();
try {
  await Promise.all([runTools(), followSession(stop.signal).finally(() => runner.abort())]);
} finally {
  stop.abort();
}
```

**Consuming the runner.** It is iterated asynchronously, one tool call at a time. Each call exposes `name` and `isError`, which is enough to log failures.

**Stopping the runner.** `runner.abort()` ends it, and the design attaches that call to the completion of `followSession`. The event loop therefore decides when tool execution ceases.

**Stopping the loop.** `stop` is an `AbortController`, and `followSession` forwards its signal to its requests. The outer `finally` fires the abort whether `Promise.all` resolves or rejects.

**The resulting requirement.** A session's event stream can break with an error, or simply finish early with none. If `followSession` returned at that point, it would take the runner down while the turn was still going. The runner reconnects on its own behalf, but `followSession` needs its own reconnection logic: it opens the stream again until it reads the status event that ends the turn, and returns only then.